When a hook or a Claude Code session's Bash tool launches another `claude`, that nested session keeps the usual prompt or denial for critical-path removals in `bypassPermissions` mode. Putting `CLAUDE_CODE_EVEN_MORE_DANGEROUSLY_SKIP_PERMISSIONS=1` on the nested command line doesn't change this; the fix is to launch `claude` from a shell of your own. The nesting restriction is not something to treat as a security boundary. The variable needs v2.1.311 or later and removes a safety prompt for destructive deletes, so it belongs only in isolated environments with expendable contents.